**Q: I've been in sales for years and still get stuck choosing a pitch. I heard the Enginy plugin for Claude will lay out three approaches to one buyer. True?**

True. The skill is called `campaign-angle-finder`, and the Enginy plugin's Claude marketplace listing describes it as comparing three ways to approach the same buyer. Each of those approaches is a campaign angle. For every angle, the skill gives three distinct things: an opening line, a pain point and a reason to reach out. The buyer stays the same across the comparison, while the opener, the problem being addressed and the rationale for making contact differ from one angle to the next.